When a postdoc finishes her contract at a university chemistry lab, the lab manager, Oyelaran, works through a departure checklist. One line says to take her off the lab's Anthropic organization, and he would like a script to do it.

Remove User, in Anthropic's organization API, removes a member from the organization. It uses the `DELETE` method with the member's user ID in the path:

```
DELETE /v1/organizations/users/{user_id}
```

One condition can stop the call. If the user is the organization's only member, Remove User fails with the `cannot_remove_last_member` error, which has HTTP status 400. In that case another member has to be added before this one can be removed. Oyelaran's script should handle that error, since a small lab could reach a point where the person leaving is the only member left.